**The starting model setting has no effect**

Tomás, a university lab's systems administrator, typed `sonnet` as the starting model for Claude Desktop on third-party (3P), and nothing changed. He then tried a name copied from the picker, `Opus 5.5`, with the same result.

The key he is editing is `defaultModel`, available in Claude Desktop 20.24353.0 or later. The app ignores it in three cases:

* `inferenceModels`, the configured model list, is set. Its first entry is then the default model.
* The provider doesn't offer the model, or the model is turned off.
* The value is a family name such as `sonnet` or a display name such as `Opus 5.5`, and no model has exactly that ID.

Tomás hit the third case. He needs a model ID that his provider offers, with `inferenceModels` left unset:

```json
{
  "defaultModel": "claude-sonnet-5"
}
```